**`generate_tool_call_response()` returned `None` on a paused turn**

*New to the Claude API. I'm mirroring the history from the Python SDK's streaming tool runner. One turn ended with `stop_reason` `pause_turn`, and `runner.generate_tool_call_response()` gave me `None`. Did something break?*

Nothing broke. A paused turn has no tool-call response, so the beta tool runner returns `None` and there is no `tool_result` user turn to record. A `pause_turn` stop occurs when a server-side tool hits its iteration limit, and the turn still counts as one that continues. Keep the assistant message in your history, skip the tool-result append, and carry on. A simple check covers it:

```python
tool_response = runner.generate_tool_call_response()
if tool_response is not None:
    history.append(tool_response)
```